**Our gateway can only verify RSA signatures. Are we stuck, or can Claude sign-in ID tokens be signed differently?**

You can change it. Signing in with Claude (a Beta Service) signs your app's ID tokens with ES256 unless you switch the app to RS256 in the Claude Console. After the switch takes effect, refreshes also return ID tokens signed with RS256, including for people whose sign-in predates the change, because a refresh follows the app's setting. Configure verification to match that setting. The discovery document lists both ES256 and RS256, but your app should accept only the algorithm it is set to. The one exception is while a switch is under way.